**I'm new to the private-equity plugin in anthropics/financial-services. I assumed the `ai-readiness` command just scores each portfolio company on its own, one at a time. Is that all it does?**

That is only one of its three parts. The `ai-readiness` command tells Claude to load the `ai-readiness` skill and scan portfolio companies for AI leverage. The per-company piece is a go / no-go gate applied to each business. The other two pieces look across holdings: quick wins are ranked by EBITDA impact across the whole portfolio, and the scan covers replays that hit multiple companies at once. According to the repository's README, you remain responsible for verifying outputs.